**How many things can leave a session parked on `requires_action` right after the agent invokes one of my custom tools?**

Two. In a Claude Managed Agents (beta) session on a self-hosted sandbox, an `idle` status with stop reason `requires_action` after a custom tool call means either that nothing serves the tool, with no worker and no client handling it, or that the call is waiting for your tool confirmation. Check both before changing any code. Timing helps separate these from a lookalike: a session that goes `idle` with `requires_action` and no error event shortly after a worker claimed it points to a memory store that the worker could not mount, which is a different failure from an unanswered custom tool call.